Clerks at a tile store are tired of clicking "OK" each time the estimating agent wants to calculate how many boxes cover a floor. The developer's code prompts on every call to the store's calculator.

Claude Managed Agents already tells the client which calls need a decision. The calculator is a custom tool, meaning the client executes it, and each `agent.custom_tool_use` event has an `evaluated_permission`. When the value is `"allow"`, the answer takes a single step with no approval prompt: run the tool and send one result. In TypeScript, with `callTool` written by the developer:

```typescript
if (event.evaluated_permission === "allow") {
  await client.beta.sessions.events.send(session.id, {
    events: [
      {
        type: "user.custom_tool_result",
        custom_tool_use_id: event.id,
        content: [{ type: "text", text: await callTool(event.name, event.input) }],
      },
    ],
  });
}
```

The prompt and the `user.tool_confirmation` event belong to calls marked `"ask"`.